**`type` and `key` after a failed `left_click`**

`left_click`, `type`, and `key` are members of the Claude API's browser use toolset (`browser_toolset_20260801`), and Claude can batch them in one turn. If the click on `ref_3` fails with a stale-reference error, the two later calls are skipped, and each gets its own result in this form, with its own `tool_use_id`:

```json
{
  "type": "tool_result",
  "tool_use_id": "toolu_01FkP8rTz6uYh2mNq4LsXw7v",
  "toolset_name": "browser",
  "is_error": true,
  "content": "Not executed: an earlier action in this turn failed."
}
```

Leaving an earlier turn's member `tool_use` without a matching `tool_result` triggers `invalid_request_error`.